**`~~category` placeholders in the productivity plugin**

`~~category` is the placeholder notation used in the files of the productivity plugin, part of Anthropic's knowledge-work-plugins GitHub repository. A placeholder is two tildes followed by a category name, and it stands for whatever tool the user has connected in that category. For example:

```
~~project tracker
```

This reference might mean Asana, Linear, Jira or any other project tracker that has an MCP server, the connector through which a tool is linked to the plugin. The user's own connection decides which product the placeholder refers to.